Authenticating with a bearer token or a credential helper, while reusing the existing `inferenceBedrockRegion` and `inferenceBedrockBaseUrl` managed configuration keys, describes one of the inference provider choices on third-party (3P) deployments of Claude Desktop. That choice is Bedrock Mantle, which version v1.13576.0 added to the provider options on 2026-06-16.